**Q: Something puzzles me. HTTP+SSE shows as deprecated in MCP since 2025-03-26, yet it's attributed to SEP-2596, the lifecycle policy. Did that proposal deprecate it retroactively?**

It reclassified it. The HTTP+SSE transport was already described as deprecated in the Model Context Protocol (MCP) specification before the feature lifecycle policy existed. The same is true of the Sampling `includeContext` values `"thisServer"` and `"allServers"`, which were deprecated in revision `2025-11-25`.

SEP-2596, the feature lifecycle and deprecation policy, brings these two older cases into the formal Deprecated state under its transition provisions. That is why the Deprecated Features registry names SEP-2596 as their deprecation SEP while showing the earlier revisions, `2025-03-26` and `2025-11-25`, as the points where they were deprecated.